`defer_loading: true` should not be set on every entry of a Claude API `tools` array, because a request in which all tools are deferred can get a 400. The safeguard is to declare at least one tool without the flag from the first request of any conversation that may ever use tools. Timing matters on models with preserved thinking, such as Claude Fable 5.2 and Claude Mythos 5.1: their `thinking` blocks are checked against the recorded tool set, so a regular tool must never be appended later to make up for the omission.